**Resending the same values to Claude Tag**

Picture a deployment script that submits the same Claude Tag settings on every run through the beta Claude Tag API (Claude Enterprise organizations only). Runs in which the submitted values match what is already stored add nothing to the Activity Feed, because requests that change nothing are skipped. If the script's request sends a secret, that exemption no longer applies, and the absence of a change does not keep the request out of the feed.